Output caps of 64,000 and 128,000 tokens per turn were each tried once per model on Anthropic's internal repository tasks. Claude Fable 5.2, at `high` effort, solved 77.4% under the smaller cap and 78.2% under the larger. Claude Opus 5.5, at `medium` effort, went from 75.6% to 68.9%. The cap cannot be the reason for that decline, because it cut off no Opus 5.5 attempt at either size. All four figures are single runs.